**Design note: a Go pipeline for very long generated reports**

*Goal.* Our reporting service produces long technical write-ups overnight. Nobody waits on them, so the Message Batches API, which handles Claude Messages API requests asynchronously at half the standard price, suits the workload. Some reports need room for far more output than usual.

*Mechanism.* The beta `output-300k-2026-03-24` raises the ceiling on `max_tokens` to 300,000 for batch requests on supported models. We turn it on for the long-report batches.

*Consequence for the client code.* In the Claude Go SDK, a beta feature moves the batch to a different service. These batches are created through `client.Beta.Messages.Batches`, while `client.Messages.Batches` remains in use for our short-summary batches, which need no beta. The long-report path is written entirely with the `Beta` twin of each batch type, starting with `BetaMessageBatchNewParams`. That struct's `Betas` field, of type `[]anthropic.AnthropicBeta`, names the feature:

```go
Betas: []anthropic.AnthropicBeta{"output-300k-2026-03-24"}
```

*Consequence for model choice.* The short-summary batches run on `claude-opus-5-6`. That choice can't carry over, because Claude Opus 5.6 is outside the models that the 300,000-token beta supports. Claude Sonnet 5.6 is excluded as well, so it is no substitute. The long-report path therefore gets its own model setting, which must name a model that the beta supports.

*Unchanged constraints.* A batch holds up to 100,000 requests or 256 MB, takes at most 24 hours, and keeps its results available for 29 days after creation. Results arrive in any order, so each report is matched to its request by `CustomID`.